# Questions and Answers: Architecture and Gotchas in a CLAUDE.md Audit

These answers describe the rubric of the claude-md-improver skill, which ships in the CLAUDE.md Management plugin in the `anthropics/claude-plugins-official` repository and audits CLAUDE.md files.

**Is a directory listing enough for Architecture Clarity?**
A basic directory listing alone earns 10 of the 20 available points. Vague or incomplete architecture information earns 5, and a file with none earns 0.

**What raises that score?**
A good overview of the structure with only minor gaps reaches 15. The full 20 goes to a clear codebase map that explains key directories, documents module relationships and identifies entry points. It also describes data flow, though only where data flow is relevant.

**What does Non-Obvious Patterns measure?**
This 15-point criterion looks for gotchas and quirks. To earn all 15, a file documents known issues, explains workarounds, notes edge cases and gives a "Why we do it this way" for unusual patterns.

**How is partial coverage of patterns scored?**
Documenting some patterns is worth 10 points, and minimal pattern documentation is worth 5. A file that records no patterns or gotchas receives 0.

**Are the architecture descriptions taken on trust?**
They are checked. The skill's assessment process includes a step that cross-references the CLAUDE.md file with the actual codebase, and verifying the architecture descriptions is one of its three parts. The other two are checking whether referenced files exist and running the documented commands, which may be done mentally or actually.